To keep track of what a weather-aware gardening advisor did, its developer has been prefixing tool steps with labels like "CALLED forecast:" and pasting the model's reasoning above each answer. The transcripts are now long and cluttered.

Two optional fields on a `Turn`, the single transcript entry in the hillclimb state schema (v2), replace both habits. The `name` field carries the tool name and applies to turns whose role is `tool_call` or `tool_result`. The `thinking` field is a string on an assistant turn that holds the extended thinking. The hillclimb report, `report.html`, shows that text as collapsible, so the reply in `content` stays readable and the reasoning opens on demand.

```json
[
  {"role": "tool_call", "name": "get_forecast", "content": "{\n  \"days\": 3\n}"},
  {"role": "assistant",
   "thinking": "Frost is due on day two, so planting should wait.",
   "content": "Hold off on the tomatoes until the weekend."}
]
```